**Does session isolation in the Claude Desktop Code tab need anything installed? I'm on a Mac.**

It needs Git, because the Code tab isolates a session by running it in a Git worktree, a separate copy of the project. Most Macs include Git by default, so you may have nothing to install. Check in Terminal:

```
git --version
```

If that command prints a version number, Git is installed. The project also has to be a Git repository for the **Worktree** option to apply. Should Git errors come up, you can ask Claude in Cowork, the part of the Desktop app that handles longer agentic work, to help troubleshoot your setup.